**Q: New to this. During setup, the privacy-legal plugin warned me that it might be "project-scoped". What triggered that, and what are my options?**

That message comes from the install scope check in the `cold-start-interview` skill of Anthropic's privacy-legal plugin (claude-for-legal). If the working directory is inside a project rather than your home directory, the skill has Claude warn you once that the plugin may be project-scoped and so able to read only files in the current directory. Claude then asks you to confirm one of two paths. You can continue with project scope and move the files you need into that folder, or you can pause and reinstall user-scoped, following QUICKSTART.md, to read documents from places like Downloads, Documents or Dropbox. When the working directory is your home directory, the check is skipped silently.